A contributor noticed that a small service used by a Model Context Protocol (MCP) group was misbehaving, and spent an afternoon asking in chat who looked after it. Nobody was certain, and one person remembered that a step had to be done by hand now and then. The MCP Infrastructure Working Group, responsible for the project's shared infrastructure and automation, has an initial deliverable for this gap: documenting existing infrastructure, its owners, and the remaining manual tasks. The record is meant to answer what exists, who owns it, and what is still done manually. Writing a service down does not transfer it, since the group does not take over services or require migrations without agreement from their owners. The contributor can bring what he learned to the Infrastructure Working Group discussion on MCP's Discord.